**Searching the event log for a run thread's result**

A developer scanning the events of a Claude Managed Agents (beta) workflow run for the value that a thread returned to the workflow will not find it, since nothing in the events records that result. What can be observed is that the thread finished. For that, watch the primary thread's stream at `/v1/sessions/{session_id}/events/stream` for the run thread's `session.thread_status_terminated` event.